The registration gaps check in `/ip-legal:portfolio --audit`, part of the ip-legal plugin in Anthropic's claude-for-legal repository, looks for applications that have stayed `pending` for a long time. Trademark applications filed more than 18 months ago and still `pending` are flagged for a status check at the office, because they may need a response to an action. Patents filed more than 4 years ago and still `pending` are flagged for a prosecution check.